`ANTHROPIC_ENVIRONMENT_ID`, `ANTHROPIC_AGENT_ID` and `ANTHROPIC_AGENT_VERSION` (an integer) are environment variables accepted by the server of the CopilotKit finance assistant quickstart, meant for platforms without a persistent disk. Their values are printed at server startup and stored in the lockfile `claude-lock.json`. They count only when that lockfile is absent, and setting only some of the three is a boot error.